A script that you run on your own laptop and a job that runs in a CI pipeline call for different credentials in the `ant` CLI for the Claude API. On the laptop, for local development or scripting, sign in interactively:

```bash
ant auth login
```

The CLI can also authenticate with API keys and named profiles. Once the work becomes non-interactive, as it is in CI, on a server or inside a container, the method to choose over interactive sign-in is Workload Identity Federation.